# Pre-launch checklist: switching a developer-tools product to Claude Sonnet 5

Use this list when a product that writes code, reviews code and operates software moves from an earlier model to Claude Sonnet 5.

**Coding agent**

- [ ] Effort is `xhigh` or `high`. The effort parameter trades intelligence against token spend, and these two levels are the ones to use for maximizing both performance and token efficiency in coding products on Claude Sonnet 5.
- [ ] The product offers autonomous features, for example an auto mode.
- [ ] Users are asked to step in as few times as possible.
- [ ] Token figures come from the right kind of agent. An autonomous, asynchronous agent with one user turn and an interactive, synchronous agent with many user turns can differ in both token usage and behavior.

**Code review**

- [ ] The team expects that recall, the fraction of real bugs that get reported, might read lower at first if the review harness was tuned for an earlier model.
- [ ] A drop of that kind is investigated as a harness effect first, since that is the likely cause, and not written off as a weaker model. On Claude Sonnet 5, precision typically rises, and measured recall can fall even though the model has become better at finding bugs.

**Operating software**

- [ ] Computer use is requested under an identifier that Claude Sonnet 5 supports: the `computer_toolset_20260801` toolset or the `computer_20251124` tool version.
- [ ] Tasks that take place inside webpages have been considered for the browser use tool, which Claude Sonnet 5 supports as `browser_toolset_20260801`.